Claude Opus 5.6 and Claude Sonnet 5.6 deliver the thinking summary after the reasoning ends. On these two models, Claude API streaming code that requests `display` set to `"summarized"` waits through a pause and prints the summary of the reasoning afterward. An application that wants to show status during that pause can use thinking titles.